**Q: More reasoning always means better output, so I should use Claude's extended thinking on every call, including my tagging and field-extraction jobs. Any downside?**

Yes, and those jobs are the ones to skip it for. Extended thinking has Claude generate reasoning tokens step by step before it gives the final response. On simple classification, extraction or boilerplate tasks, that step adds latency and cost without actually improving the results. You wait longer and pay for more tokens to get an answer that is no better. Save extended thinking for work where reasoning pays off: math and multi-step logic, code debugging, regulatory analysis, and questions that involve trade-offs or comparing options.